`sandbox_egress_restricted` is an error code that the Claude Admin API's Create Tunnel Certificate endpoint can return, with HTTP status 403. The code is the value of `error.details.error_code` in the response body. The endpoint, `POST /v1/organizations/tunnels/{tunnel_id}/certificates`, registers a CA certificate for an MCP tunnel, is in beta and is deprecated. It can also return the general HTTP errors that apply to any method.